World Wide Technology (WWT) is a large, privately held global technology solutions provider with more than 35 years of experience. Anthropic's customer case study on the company lists its location as North America, its industry as software and the featured product as Claude Code. WWT delivers solutions in AI and data, cloud, cybersecurity, networking, data center and automation. Its customers are enterprises, public sector organizations and service providers.